For a money unit, a second-grade teacher has an item with one coin drawn on the page. Wanting to hint at its size without naming it, he considers describing it as smaller than other coins, and wonders whether that is fair.

The `k12-check-for-understanding` skill in Anthropic's anthropics/k12-teacher-skills repository says no. Each figure in its checks has a written description that students can work from, and that description must state only what the picture carries.

A comparison needs both things drawn. With a single coin on the page, a phrase like "one of the smaller coins in the jar" reports something no reader can see, because the other coins are not in the figure. Under the skill's rule, Claude can write a comparison into the description only when the figure shows both of the things being compared.